Computer use and browser use with Claude incur token costs beyond the toolset definition overhead. Screenshot and zoom images that come back in tool results are billed as image input for either tool. Non-image results count as well: with computer use, the tool execution results returned to Claude consume tokens, and with browser use, so do text results such as accessibility trees, page text, and console or network entries.